Planning a Telegram message involves several decisions: whether to broadcast it in a channel or open it as a group discussion, which single audience it addresses, what purpose it serves, which format it takes, and what participation or reading action is appropriate. A message brief gathers these choices. The Claude marketplace plugin Telegram Posts Skills - Automations.app includes a skill for planning or revising such a brief, named `telegram-channel-group-post-brief`.